**Q: First time using Claude's Excel Skill. How much detail should my prompt have? Is "make me a financial dashboard" the kind of thing people write?**

The Claude Cookbook notebook "Claude Skills for financial applications" (October 15, 2025) is far more specific and goes sheet by sheet. Its prompt for the `xlsx` Skill, sent from Python to `claude-sonnet-5-5` in a beta request, states the number of sheets, names each one, and lists the rows or metrics. It also names the formulas (SUM, AVERAGE, MAX), the formatting (currency formats, bold headers, borders) and the chart. An excerpt:

```text
Create a financial dashboard Excel workbook with 2 sheets:
Sheet 1 - "P&L Summary":
- Add a Total column with SUM formulas
- Apply currency formatting and bold headers
- Add a simple bar chart showing quarterly revenue
Sheet 2 - "Key Metrics":
- Average Quarterly Revenue: AVERAGE formula
- Best Quarter: MAX formula to identify
```